**Q: Nobody on my team is going to read a long AI policy. Can Claude make it usable for individual departments?**

Yes. Ask Claude for condensed, role-specific versions of the policy it drafted. Different staff need different levels of detail, and a short summary aimed at one role makes the policy easier to act on. For the people delivering services, you could write: "Create a one-page summary for program staff focused on beneficiary data protection." Beneficiaries are the people your nonprofit serves. For the development team, the request might be: "Draft guidelines for development team covering donor communications and prospect research." Each prompt names a role and the topics that matter to it, a pattern you can repeat for other groups.